Inside a robotics lab's network runs an MCP server that exposes the test-rig schedule, and no outside host can connect to it. The team wants its agent to use those tools and would rather not operate a tunnel.

The MCP connector doesn't fit, because it connects from Anthropic's side and needs an HTTP endpoint that Anthropic can reach, directly or through an MCP tunnel. Claude Managed Agents (beta) self-hosted sandboxes offer another way: make the worker the MCP client, and declare each server tool on the agent as a `custom` tool.

The agent emits `agent.custom_tool_use`. The worker forwards an allowed call over its open MCP session and posts the response as `user.custom_tool_result`. The server needs no inbound connectivity from outside, though Anthropic receives the tool definitions, each call's input and each result. For Python, install an MCP SDK alongside Anthropic's:

```bash
pip install "anthropic[mcp]" "mcp>=1.24"
```